A developer of an essay-feedback tool wants a five-segment progress bar. Her plan is to match words in Claude's streamed status lines, advancing the bar when she sees "Outlining" and counting lines to estimate completion.

Those lines are thinking titles, a beta feature of the Claude Messages API that says what Claude is working on while it thinks. They come from a streamed request with `thinking.display` set to `"titles"` and the beta header `thinking-display-titles-2026-12-01`. Code should not parse them. Their wording can change, the number of them can change, and so can the language they are written in, so keyword matching and line counting have nothing stable to rely on.

The tool should display the latest title as it is. For continued progress, she can add an estimated token count to the same stream.